SEP-2260, a Model Context Protocol (MCP) proposal created 2026-02-16, gave advice to implementers whose servers send unsolicited server-to-client requests immediately after initialization, which is typically URL elicitation. Elicitation is the mechanism by which a server gathers additional input from the user. The proposal encouraged performing these requests lazily: the server holds off until a client-to-server request needs that information from the client, and then sends its request within the scope of that client request.